**Q: In my stateless chatbot I trim history by overwriting old turns with a recap. How does that translate to message threads?**

It becomes a new thread. A message thread (Messages API beta, header `message-threads-2026-08-12`) keeps the conversation on the server and is append-only, so earlier turns can't be replaced. Write the summary in your own code, then send it as an ordinary message in a new create request that also carries `system` and `tools`. The thread-related part looks like this:

```json
{
  "messages": [{"role": "user", "content": "<your summary>"}],
  "thread": {"type": "create"}
}
```

Continue from the new response's `id` afterward. Compaction on demand isn't an alternative here: a request with `thread` returns a 400 if it sets the `compaction` parameter.